**Sorting users by an activity metric**

Members are listed by `email_address` unless a Claude Enterprise organization picks another sort field. The alternatives are `web_search_count`, `last_activity_date` (only with `starting_date`) and certain metrics within `chat_metrics`, `chat_cowork_unified_metrics`, `claude_code_metrics.core_metrics`, `cowork_metrics`, `design_metrics` and `office_metrics` (excel, outlook, powerpoint, word). Only selected metrics in those groups qualify, and a field outside the supported set gets a 400. The Claude API takes the choice in the `order_by` parameter of List User Activity, as in this sort by Claude Code commits:

```http
GET /v1/organizations/analytics/users?order_by=claude_code_metrics.core_metrics.commit_count
```